Attaching a workshop agenda in Claude Code sets off a short exchange. Claude Code asks the MCP server for whatever resource sits at `agenda://spring-workshop`. The server executes the function registered for that address, which gets the agenda from a booking system. What comes back is JSON holding three things. The agenda's content is in `text`, the format label `text/markdown` is in `mimeType`, and the address itself is in `uri`.